"The world's most comprehensive pharmaceutical drug and clinical trial intelligence database" is the phrase one Claude marketplace listing uses for the data its connector reaches. The listing says that Springer Nature powers the database and that Claude's access to it is real-time. The product making this claim about itself is AdisInsight, a connector that users can add to Claude from claude.com.